Every spring, a school's operations director named Tobias prints the bids from catering companies, highlights prices in yellow, and keeps a notepad of what each bid charges extra for. Last year he missed a cancellation clause near the back of one PDF. The manual routine has four parts: reading several PDFs, tracking different pricing structures, separating what is included from add-ons, and catching contract-term differences buried in fine print. Claude takes over that work. Tobias uploads the bids to a chat with Claude and says what matters for his decision. Claude reads all the proposals, identifies the pricing structures, highlights meaningful differences, flags terms that need attention, and creates a comparison spreadsheet containing the details he needs to decide.